A developer who just inherited a prompt-screening server at a courier company sees dozens of denials in its logs, yet nobody reports being stopped in Claude. Is the integration broken?

Check the Inference hooks settings page for the Claude Enterprise organization, reached from **Data and privacy** under **Organization settings**. A **Shadow mode — not blocking** badge there means shadow mode is active: the AI security server receives live traffic and returns verdicts, but its denies don't block requests. Logged denials with no refusals are the expected result.

To make denies count, an Owner or Primary owner sets **Mode** under **Failure handling** to **Allow the request** or **Block the request**, with **Enforce verdicts** on. Even while the badge shows, a few files are still refused if **Check files** (beta) is on, for example if Anthropic can't read the organization's settings.